**Decision guide: questions to settle before connecting Nimbus Land to Claude**

**Does it do the job you have?** Nimbus Land is a Claude marketplace plugin for taking what you build in Claude to the web and running it afterwards. Logs, errors and builds are part of what it offers alongside the hosting.

**Where is the app hosted, and in what currency is it priced?** The marketplace listing describes Nimbus Land as app hosting on servers in Canada. Pricing is in CAD, that is, Canadian dollars.

**What does it take to try it?** A newcomer can open a Nimbus Land account while connecting the plugin. No card is required to begin. The account opens with a free trial that lasts 14 days and comes with $10 CAD of usage.

**What limits the plugin's actions?** The listing says: "Every call is checked against the access you approved and your role in your organization." It also separates two kinds of tool. Those that only read are marked as read-only, and those that change things ask before acting.

**Do you trust the developer?** The listing carries a warning to use plugins only from developers you trust. It gives the reason directly: Anthropic does not control which tools developers make available, and it cannot verify that those tools will work as intended or that they won't change.